Change folder… and `/cd` are the two ways Claude Desktop offers to move an SSH or WSL session to another folder. WSL stands for Windows Subsystem for Linux. One condition applies: the session must have no worktree. Anthropic shipped this for Claude Desktop the week of December 14–18, 2026.

```
/cd
```